Claude fast mode pricing is a multiplier on standard rates, and it holds across the full context window. Requests with more than 200k input tokens are included. Two other adjustments stack on top of fast mode prices: the prompt caching multipliers and the data residency multiplier. A cost estimate for a `speed: "fast"` request therefore begins with the model's fast mode price and then applies whichever of those multipliers are relevant.